**Two configs in my Claude latency search are basically equally fast. I'd just take the one with the lower raw number of seconds. Any reason not to?**

Yes, if your test can't tell them apart. A measured latency search, which compares many changes on an eval, fixes in advance a test for what counts as a difference in seconds. Configurations (combinations of model, effort and thinking) that this test cannot separate are tied, whatever the raw figures say. Settle the tie in this order: higher quality first, then lower cost, then fewer changes from the baseline, which is your current setup. This tie-break is itself one of the decision rules written down before the first comparison.